Priya is building a Claude Code plugin in a folder on her laptop. After each edit she has been hunting through `~/.claude/plugins/cache/` for a copy to overwrite, and she can't find one.

No copy exists because of how she loads the plugin. Claude Code loads a directory passed with `--plugin-dir` in place on her machine, reading the files from where she keeps them. Skills-directory plugins, the ones kept under `~/.claude/skills/` or `.claude/skills/`, load in place the same way. She should edit the original folder and stop looking in the cache.

Archives are handled differently. When a colleague sends her a `.zip` and she passes it to `--plugin-dir`, or when she loads an archive with `--plugin-url`, Claude Code first extracts it into a session temp directory.